**I'm new to the admin side of the Claude API. What is a "telemetry destination"? And if I set up two of them, which one gets my workspace's data?**

A telemetry destination is an OpenTelemetry destination, and it belongs to an organization. It bundles four things: an OTLP/HTTP endpoint, the request headers that go out with every delivery to that endpoint, what the exported spans contain, and which workspaces it covers. The Claude API represents it as a `TelemetryDestination` object.

With two destinations, both can receive the data. A workspace's spans go to every enabled destination that covers that workspace. If one of your two destinations is disabled, or doesn't cover the workspace, it receives none of that workspace's spans.